The input of a Claude Code `ConfigChange` hook, which runs when a configuration file changes during a session, adds two fields to the common input fields. `source` says which configuration type changed. `file_path` is optional and gives the path of the modified file. A change to the project settings file produces input like this:

```json
{
  "session_id": "abc123",
  "transcript_path": "/Users/.../.claude/projects/.../00893aaf-19fa-41d2-8238-13269b9b3ca0.jsonl",
  "cwd": "/Users/...",
  "hook_event_name": "ConfigChange",
  "source": "project_settings",
  "file_path": "/Users/.../my-project/.claude/settings.json"
}
```